**I keep ending up with the same person entered twice in contact tools. How does Bondery handle saving someone from Claude, and is there anything I should watch for?**

Saving is done by the remember skill in the Bondery plugin for Claude. It stores a person, a conversation or a note in Bondery, and it needs Full access. Before saving, it searches Bondery first so that, in the plugin listing's words, "a duplicate never lands." The detail to watch is important dates: remember replaces them as a whole list, so the list it saves becomes the person's full set of important dates rather than being added to the old one.